**Where each detail of a listed memory store appears**

To identify a memory store in the Claude API's example response for the beta List Memory Stores call (`GET /v1/memory_stores`), read the value `memstore_01Wf3kQ8tZxB2mVr7HcJ4aNd`, which sits in `id`. The label "User Preferences" is in `name`, and the text "Per-user preferences and project context." is in `description`. The timestamp `2026-03-15T10:00:00Z` fills both `created_at` and `updated_at`, while `archived_at` shows `null`. An empty object, `{}`, occupies `metadata`, and the string `"memory_store"` is the value of `type`.